`The projects in project_ids[] have too many sessions to list by project.` starts a 400 `invalid_request_error` message from the Claude Compliance API's `GET /v1/compliance/apps/sessions/remote`, the list of sessions that run in the cloud. It means that the named projects hold more than 5,000 sessions between them; the limit applies to the combined total. Naming fewer projects per request is one fix. For a request that names a single project, the second sentence of the message begins `List without project_ids[]` instead.